Two coworkers at a wedding photography platform share a small reporting tool for their Claude organization, each running it with their own key. They wonder whether both runs can do the same things.

They can't assume so. The Admin API, Claude Platform's way to manage members, workspaces, invites, and API keys in code, accepts a personal key or a service account key provided the key is scoped to the organization. Such a key carries the permissions of its linked account, so what each coworker's run can do depends on whose account stands behind the key.

The tool can send the key in the `x-api-key` header or in the `authorization: Bearer` header. Some operations remain out of reach for these keys. Service-account, federation-issuer, and federation-rule endpoints take only an `org:admin` access token, as do, by default, sensitive actions in a Claude Console organization.